**Q: I assumed `--relogin` in the MCP Inspector CLI only clears local tokens. Does it touch anything on the server side?**

It can. `--relogin` deletes the stored OAuth state for that server before the CLI connects, and that is the local part. It also revokes the grant at the authorization server whenever that authorization server advertises a revocation endpoint. To clear the stored state while skipping the revocation, add `--no-revoke`:

```bash
mcp-inspector --cli https://api.example.com/mcp --transport http \
  --method tools/list --relogin --no-revoke
```

The flag pairs well with `--oauth-debug`, because a run with a still-valid stored token makes no OAuth requests and so has no steps to print.